`format` is an optional field of `StringSchema`, the text-field definition used in Model Context Protocol (MCP) elicitation forms, which servers request with `elicitation/create` to get non-sensitive information from the user via the client. The 2026-07-28 specification restricts it to four values: `"uri"`, `"email"`, `"date"` and `"date-time"`. Any other value falls outside the type, and the field may be omitted altogether.

```ts
format?: "uri" | "email" | "date" | "date-time";
```